**A conversation about slow replies, overheard between two engineers**

Mara had a chat widget built on the Claude Messages API, and she wanted to turn off thinking, the reasoning step that precedes Claude's answer.

"What bothers you about it?" Devin asked.

"Two things. Replies feel slow, and customers can see the reasoning text."

Devin took the second complaint first. "Visibility has its own setting. Set `display` to `"omitted"`, which is one of the display values in the thinking configuration. If hiding the text is all you want, thinking can stay on."

"And the speed?"

"Lower the effort setting before anything else. Responses get faster or cheaper, and Claude can still think when a rare hard question shows up. There's a practical reason too: many models won't let you turn thinking off."

Mara pointed out that most widget questions were one-liners about opening hours. Devin agreed that short, routine tasks are where thinking off saves time and tokens. "It costs you on anything with several steps, though, because quality drops. So run the short task at `low` effort and time it. If the measurement says it's still too slow, you have grounds to turn thinking off on a model that allows it, such as Claude Haiku 5.5 or Claude Sonnet 5.5."

"We might move to Claude Sonnet 5.6 later."

"Then the switch goes away. Claude Sonnet 5.6 always thinks, and anyone coming to it from thinking off should begin at `low` effort. Code that turns off thinking fails on a model that always thinks, while low effort works on both kinds."